Adversarial review, not first drafts, produced the catches in the dogfood map and inventory, according to the Claude Code Migration Kit, which points to RUN-NOTES for this. That finding is why the kit accepts paying double for verification of the dependency map, running two reviewers in separate contexts. The argument appears in `prompts/01-dependency-map.md`, which describes the two contexts as the point of the review.